"Block all desktop extensions" is a Claude Desktop option for an organization. It blocks every desktop extension, even those on the organization's desktop extension allowlist. Choosing or clearing the option produces a `claude_desktop_extensions_blocked` update in a `ClaudeOrganizationSettingsUpdated` activity from the Compliance API. A `current_value` of true means the option is chosen, and false or null means it is not.

```json
{
  "type": "claude_desktop_extensions_blocked",
  "previous_value": null,
  "current_value": true
}
```